**Estimating token spend for 1,000 research tasks on the Claude Messages API**

A team wants a rough bill for 1,000 research tasks and starts from Anthropic's DeepResearch Bench II runs of November 3, 2026, which covered 50 tasks. Effort (`low`, `medium`, `high`) is the setting that trades cost for intelligence. This Python snippet scales the measured cost per task:

```python
# setting: (USD per task on all 50 tasks, USD per task on the 44 fully graded)
cost = {
    "Claude Sonnet 5.5, high":  (1.11, 1.13),
    "Claude Opus 5.5, medium":  (1.61, 1.68),
    "Claude Fable 5.1, low":    (3.55, 3.85),
    "Claude Fable 5.1, medium": (4.44, 4.77),
    "Claude Fable 5.1, high":   (5.69, 6.10),
}
for setting, (all_50, graded_44) in cost.items():
    print(setting, round(all_50 * 1000), round(graded_44 * 1000))
```

The output spans $1,110 USD to $6,100 USD. The second column belongs beside the scores, which are means over the 44 tasks that every setting answered and the judge, Claude Opus 4.6, fully graded. There Sonnet 5.5 scored 57.2% and Opus 5.5 59.6%, so about 1.5 times the spend bought 2.4 points (95% interval 1.0 to 3.8). Fable 5.1 scored 60.2%, 62.1%, and 62.5% as effort rose: 1.9 points from `low` to `medium`, and 2.3 points (1.3 to 3.3) from `low` to `high`, with differences taken before rounding.

These prices cover only the model's own tokens at list prices. The evaluation harness hosted the search and fetch tools, which added no charges, so tool fees are absent from the estimate. The workload behind the figures was specific as well. The agent had no shell, ran 12 to 33 searches per task, and got an error from about a quarter of its fetches. Its Anthropic web index held nothing dated after March 17, 2026, and excluded each task's source article and the benchmark's own paper and dataset.